Choosing terms and retention settings for Claude is only part of a lawyer's preparation. Anthropic also points lawyers to how they handle client consent and engagement letters, and suggests taking a look at both. For professional guidance on the topic, a lawyer can turn to the several bar opinions that cover it, one of which is ABA Formal Op. 512, from 2024. Anthropic's suggestion is its perspective on public authorities as of June 2026 and does not replace advice from counsel.